**Q: Enterprise Frontier Safeguards was in public beta in late November 2026, correct?**

Yes. Anthropic described Enterprise Frontier Safeguards (EFS) as "now in public beta" on November 23, 2026, in a note closing its published interview with Todd Lohr, KPMG US Vice Chair and Head of Client Technology & Innovation. That status applies as of that date.

EFS is Anthropic's offering for detecting sophisticated misuse while staying compatible with zero data retention (ZDR), under which neither Anthropic nor any cloud providers retain enterprises' data. KPMG had an early look at EFS, and Lohr spoke about its benefits in the future tense, saying that it "will allow us to move faster, with confidence" in how and where KPMG can use AI.